An engineering director would rather all work with Claude in Slack happen in channels where the team can see it, and he doesn't want to fund private chats from colleagues who never connected a Claude account.

Claude Tag's **Allow direct messages** toggle does both. An Owner of the Claude organization goes to `claude.ai/admin-settings/claude-tag`, selects **Edit** on the **Direct messages** row and turns the toggle off in the dialog. The change saves as soon as the toggle flips. Claude then stops answering organization-billed DMs from members without a Claude account, including members who have already started.

The toggle isn't limited to those members. People who have connected a Claude account can't DM Claude either, and Claude also stops answering in group DMs, so it's reachable only in channels. If connected members need their DMs, the restriction toggle is a different way to stop these organization-billed DMs.